When a Claude Managed Agents client has both live preview text and a finished message, it has to know which one to trust. The preview, built from event deltas (a beta feature), is best-effort and exists for display. Skipping it costs nothing in completeness or correctness of the session event stream. The version that counts as the record in every case is the one delivered in the buffered `agent.message` event.